`line` is a read-only String attribute on each item of the Anthropic Terraform provider's `anthropic_models` data source. It names the model line that a model belongs to, such as `opus` for both Claude Opus 4.5 and Claude Opus 4.6. The available values are "haiku", "sonnet", "opus", "fable" and "mythos", and more lines may be added. For a model that belongs to no line, the value is `null`. A line should not be inferred from the `id`.

```hcl
data "anthropic_models" "example" {}

output "opus_ids" {
  value = [for m in data.anthropic_models.example.items : m.id if m.line == "opus"]
}
```